**Review notes: a custom skill for Claude called "office-helper"**

A custom skill is one that a user creates and uploads to teach Claude a specific workflow. These notes review a draft against Anthropic's best practices for skills.

*Submitted description:* "Helps with office work."

*Submitted contents:* instructions for brand-compliant slide decks, for expense summaries, and for onboarding emails, all in one skill.

**Comment 1: the scope is too broad.** Three unrelated jobs share one package. Skills should be organized by purpose, with separate skills for different purposes instead of one that is meant to do everything. Split this into a slide deck skill, an expense summary skill, and an onboarding email skill.

**Comment 2: the description gives Claude nothing to act on.** A specific description tells Claude when to invoke a skill, and "office work" could mean almost any request. After the split, each skill can state its occasion plainly:

- "Use when creating a presentation that must follow our brand guidelines."
- "Use when summarizing a list of expenses by category."
- "Use when writing a welcome email for a new hire."

**Comment 3: one trial prompt isn't enough.** The author reports trying the skill once. After uploading each new skill in Customize > Skills, run a few different prompts against it to make sure it behaves as expected. For the expense skill, try "Summarize these receipts" and also "Group last month's spending by category."

**Verdict:** changes requested. Resubmit as three skills, each with a specific description and the test prompts used.